A Go service drives an agent that tidies a blog's content files. Partway through a run the output stops: the agent was about to use a tool, and nothing further arrives. The service prints messages but never checks whether the session wants an answer.

Claude Managed Agents can pause a tool call until the application decides on it. This happens under the `always_ask` permission, or under `auto` when no determination was made. In the Go SDK's beta API, the pause is visible in the `EvaluatedPermission` field of the union event that the stream returns, so the check needs no type switch:

```go
for stream.Next() {
    current := stream.Current()
    if current.EvaluatedPermission == anthropic.BetaManagedAgentsAgentEvaluatedPermissionAsk {
        // this tool call is paused for your decision
    }
}
```

`stream` is the result of `client.Beta.Sessions.Events.StreamEvents`. Inside the branch, the service sends a tool confirmation event that allows or denies the call. Agents using `auto` need this branch too.